**We applied Anthropic's Terraform file a while back, and activate now says the bucket is from an earlier setup template. What's the update procedure?**

Update the bucket with the current file. For customer-owned storage on Google Cloud Storage in Enterprise Frontier Safeguards (beta), the steps are the same whether the Admin API's activate request or the Claude Console's **Test setup** reported it:

1. Wherever you listed Anthropic's accounts, add any new ones.
2. Click **Finish setup** in the Claude Console, enter your project's ID, and download the file over the old one in your folder.
3. Run `terraform init`, then your apply command with the same values.
4. Wait 10 minutes, then activate again or click **Test setup**.

Read the plan in step 3 before confirming. If it fails, or would destroy or replace anything, answer `no` and contact your Anthropic account team.